Tessera AI, a Claude-powered platform listed on the Claude Marketplace, opens its pitch with a diagnosis of why large modernization projects fail to finish. In the words of its listing, "Most ERP and data transformations stall because no one fully understands the systems being changed." The claim is Tessera's own, and it frames the company's product, which maps code, configuration and data across a customer's systems.